Why would read-only searches run one at a time in an agent built on the Claude API? If they are sent as bash commands, the developer's harness code cannot distinguish them from something unsafe to run in parallel, such as `git push`, so serializing is required. The remedy is to expose the searches as dedicated tools, `grep` and `glob` for instance, and mark them parallel-safe.